Before a Claude Agent SDK app can rewind an agent's file edits, the SDK has to be tracking them, and one boolean option switches that tracking on. Its name follows each language's style. TypeScript uses camel case, `enableFileCheckpointing`, while Python uses snake case, `enable_file_checkpointing`, as an argument to `ClaudeAgentOptions`.

```typescript
import { query } from "@anthropic-ai/claude-agent-sdk";

const response = query({
  prompt: "Refactor the authentication module",
  options: { enableFileCheckpointing: true }
});
```

```python
options = ClaudeAgentOptions(enable_file_checkpointing=True)
```